**Q: We only have one plant. Does the Claude for Manufacturing setup still need a site section?**

Yes. In the plugin's config profile, the setup file that every skill reads by heading match, one plant is still a site. A single-site plant gets one site block named `(default)`, with a heading like this:

```markdown
### Site: Fairview (default)
```

The profile gives two reasons for this. The read path stays identical for every skill, whether the company runs one plant or several. Also, if you add a second site later, nothing changes about how the first one is read.